**Who may check or unlink a Linked billing customer**

Only the operator service account of the app named in `oauth_app_id` can check a customer's link status or unlink the customer through the Claude API's user profile calls. Being the correct account isn't enough if its token is restricted to a single session. In the Linked billing feature of Claude Platform OAuth, which is in beta, a different caller or a one-session token makes `GET /v1/user_profiles/{id}` and `POST /v1/user_profiles/{id}/unlink` alike refuse the request with `403`.